Overriding an agent's model, or listing a predefined agent that ends up unused, can decide whether a Claude Managed Agents session gets created. The model in effect after overrides is the one the API evaluates for the agent. Every listed predefined agent has its model evaluated too, and never being started earns no exemption. This evaluation is the async tools model check, applied when a create request enables `async_tools` so that the agent can continue during tool calls.